**Zoom Video SDK for Web: can I share system or tab audio automatically, with no click from the user?**

No. Sharing audio along with a screen share requires a user gesture, because browsers require user interaction before audio can be shared. The screen share guide in the Zoom plugin (anthropics/knowledge-work-plugins repository) lists this as a key point. Start the share from something the user does, such as clicking a button, and pass `audio: true` to include system or tab audio:

```javascript
await stream.startShareScreen(canvas, {
  audio: true,
});
```

Here `stream` comes from `client.getMediaStream()` and `canvas` renders the share preview. Afterwards, `stream.getShareAudioStatus()` reports the share audio status, and `muteShareAudio()` and `unmuteShareAudio()` mute and unmute the shared audio.